**Joining Claude Enterprise conversations with endpoint telemetry**

Claude Enterprise chats, files, projects, and activity events can be viewed together with endpoint telemetry in a single detection and response platform. The vendor behind this is Evoke Security, whose runtime threat detection and response for AI agents already covers Claude Code and Cowork. What adds the conversation layer is Evoke's integration with the Claude Compliance API, Anthropic's API for monitoring Claude activity from security tools. A Claude Enterprise organization's Primary Owner is the only person who can enable that API.